A developer building a chat front end for a data team has an agent that launches slow jobs through its tools. He wants users to be able to ask a follow-up question while a job is still running, and he has been sketching a second agent just to answer messages in the meantime.

Managed Agents in the Claude API (beta) has a session setting for this. The optional `async_tools` parameter of `POST /v1/sessions` controls whether the agent can keep working and respond to messages while its tool calls run. It defaults to disabled, so he must choose `enabled` when creating the session.

Async tools are supported only on select models. If he requests `enabled` and the session's model does not support async tools, session creation fails with an error. His code should handle that failure, especially when the agent's model changes.